**Polling or events for new Safety Cases?**

*What are my choices for noticing new Safety Case and Safety Notice files on Amazon S3 without touching the bucket?*

Enterprise Frontier Safeguards (beta on Claude Platform) gives you two approaches. One is a recurring job that lists `review-cases/` and `review-notices/` with `ListObjectsV2`, compares the result with the previous run's list, and alerts on each new object. The other is turning on AWS CloudTrail data events for those two prefixes and matching `PutObject` and `CompleteMultipartUpload` in an Amazon EventBridge rule.

With EventBridge, a match doesn't always mean a new case. Anthropic can overwrite a Safety Case file, for example when the case closes, so the rule can match one file more than once. Read `status` in the file to see where the case stands.